Two connectors are on a university technician's list this week. One signs in through Entra; the other uses an identity provider that accepts the return from sign-in only on the exact port written in its registration. He wonders whether to pin a port number for both.

Only the second needs it. In Claude Desktop on 3P, each connector is an entry in `managedMcpServers`, the managed list of MCP servers, and an entry that uses the organization's own OAuth client (Bring your own client) can set `oauth.callbackPort`. The value is an integer. Set it only if the identity provider requires an exact-match redirect port. Entra accepts any port, so the Entra entry leaves it out. For the strict provider, he enters the registered port, here 8765 as an example:

```json
"oauth": {
  "clientId": "<client-id>",
  "authorizationServer": ["<issuer-url>"],
  "callbackPort": 8765
}
```